Blank bubbles appear in a golf tee-time app's chat whenever a player asks about conditions at a course. The code prints only text, and these replies hold a request to run the app's weather function. When Claude calls a client tool, meaning a function that the application executes, the Claude Messages API response has a `stop_reason` of `tool_use` and one or more `tool_use` content blocks:

```json
{
  "role": "assistant",
  "content": [
    {
      "type": "tool_use",
      "id": "toolu_01A09q90qw90lq917835lq9",
      "name": "get_weather",
      "input": { "location": "San Francisco, CA" }
    }
  ]
}
```

Each block has three parts. The `id` uniquely identifies that particular block, `name` says which tool is being used, and `input` is an object holding the input passed to the tool. The app should branch on `stop_reason` and loop over `content`, because several `tool_use` blocks can arrive in one response.